Lucía tightened a rule on one of the Anthropic Terraform provider's resources, and now the `breaking-changes` job on her pull request is red. She wants to know what kind of difference makes that job fail.

The job runs tfcompat, the breaking-change check in `tools/tfcompat/` of the anthropics/terraform-provider-anthropic repository. It builds the provider from the base (the branch her change targets) and from the head (her version), then runs Terraform's validate and plan on the same configurations with each. The check fails if the head rejects, replaces, or changes something that the base did not. The test is relative to the base: if Lucía's stricter rule makes her build reject a configuration that the base build accepted, that is one of the three failing cases. A new replacement or a new change counts too.